**A spreadsheet that stops at twenty rows**

Priya, a finance analyst, pulls her company's token usage per workspace and gets only 20 rows, though the company has about 300 workspaces. She is calling the Claude API's beta Get Token Usage By Dimension endpoint, and 20 is the default page size. The `limit` query parameter sets the number of rows per page, from 1 to 1000:

```
GET /v1/organizations/analytics/usage?starting_at=2026-03-01T00:00:00Z&group_by[]=workspace_id&limit=1000
```

Beyond 1000 rows, she passes the response's `next_page` value as `page`. The extra rows split out by `cost_type` or `token_type`, which don't count toward `limit`, occur only on the cost endpoint and not on this usage endpoint. The request needs an API key with the `read:analytics` scope or an Admin API key. Organizations with HIPAA readiness enabled can't use the endpoint and receive a 400 error.